**Troubleshooting Enterprise Frontier Safeguards workspaces**

These entries cover Enterprise Frontier Safeguards (EFS), the beta Zero Data Retention offering in which Anthropic writes safety data to a bucket that you own.

**Requests to a workspace began failing some time after a key change.** On Claude Platform, check whether the workspace's customer-managed encryption key was revoked or disabled. Once a key has taken effect, revoking or disabling it does not necessarily stop traffic at once. Requests can keep succeeding for up to an hour, and after that, requests to the workspace fail. Look back over that hour when searching for the cause.

**Some features disappeared after a key was attached.** Attaching a customer-managed key turns off some features, and the attachment is permanent. Before attaching a key to any other workspace, check which features it turns off.

**The settings saved, but no Transcripts or Safety Cases arrive.** Transcripts are readable copies of prompts and responses, and Safety Cases are what your team reviews under EFS. Compare the bucket chosen under **Safety Case and Transcript storage** with the one under **Sealed Safety Data storage**. A successful save does not prove delivery: if the two differ, the bucket chosen for Transcripts and Safety Cases might not get them. Select one bucket for both settings.

**Access Transparency shows nothing for data in the bucket.** This feature logs access by Anthropic personnel to your data, within what it covers. On Claude Platform it keeps no record for data held in customer-owned storage, so an absence of entries for that data is expected. On Claude Platform on AWS, Access Transparency turns on for one workspace at a time, so confirm its status for the specific workspace you are checking.